**Q: Once `docket-watcher` finishes, does it automatically post the results to Slack? I assumed notifications came preconfigured.**

They don't come preconfigured. The README for the `docket-watcher` template in Anthropic's anthropics/claude-for-legal repository leaves delivery to the deploying team and lists "Wire delivery" among the steps needed before the template works in production.

It describes three routes for the team to set up. Your docketing system ingests the structured deadline file, `./out/deadlines.yaml`. The narrative report goes to Slack, email or your matter management workspace, so Slack is one option among three. Critical flags route to whoever the team chooses to alert, or in the README's words, "whoever you want woken up." The deadlines in that file still need a licensed attorney's verification before they are calendared.